The Claude Opus 4.8 price list has five token rates, each quoted per million tokens (MTok):

| Item | Price / MTok |
| :-- | :-- |
| Input | $5 |
| Output | $25 |
| 5-minute cache write | $6.25 |
| 1-hour cache write | $10 |
| Cache read | $0.50 |

The three cache rates belong to prompt caching. Requests sent through the Batch API receive a 50% discount, which covers input and output alike.